**Two defaults that widen who gets the work**

Sofia builds internal tools for a property firm. She listed a single cheap reader agent under her planning agent and assumed nothing else could receive tasks.

With the Claude Managed Agents `multiagent_20261001` type (beta `managed-agents-2026-04-01`), two other routes are enabled by default. The first is inline agents, which the orchestrator (her planning agent) defines itself and which run on the orchestrator's model. The second is workflow runs, where the server executes a program that the orchestrator writes to run many agents and combine what they return.

Both are active unless she switches them off. Since inline agents use the orchestrator's model, work sent to them doesn't land on her cheap reader. If Sofia wants delegation limited to her listed worker, she sets `subagents.inline_agents` and `workflows` to `{"type": "disabled"}` in the `multiagent` block.